New to a fintech infrastructure team, Kwame inherits a Claude organization with an entry named `ci-deploy-bot`. It clearly isn't a person, and before retiring it he wants to know what it is and where its access is defined.

In the Claude API's beta organization endpoints, this entry is a service account, represented by a `BetaServiceAccount` object. A service account is a named non-human identity within the caller's organization. It is a pure identity, consisting of a name plus an organization. Authorization lives on whatever references the service account, namely federation rules.

Kwame should therefore look at the federation rules that target `ci-deploy-bot` to understand its authorization. Those rules also matter for retirement: Archive Service Account (`POST /v1/organizations/service_accounts/{service_account_id}/archive`) returns HTTP 400 while any live (non-archived) federation rule targets the account. That call requires an OAuth access token with the `org:admin` scope and does not accept Admin API keys.